A `results.jsonl` file that labels its cases with `case_id` needs no renaming before a hillclimb eval report is built on Claude Platform, and the same holds for files that use `id` or `prompt_id`. All three keys are accepted as the case id by the built-in `adapter.load()`. That tolerance reflects where the v2 schema applies: it describes what comes out of the adapter for the renderer, not what the adapter demands of a run directory.